# Questions and Answers for Zoom Meeting SDK Developers on Linux

The answers come from the Linux reference in the partner-built Zoom plugin of anthropics/knowledge-work-plugins.

**How is a bad JWT told apart from a timeout?** The `AuthResult` value differs. An invalid JWT token gives `AUTHRET_JWTTOKENWRONG`, and a timed-out operation gives `AUTHRET_OVERTIME`. An empty key or secret is `AUTHRET_KEYORSECRETEMPTY`, and success is `AUTHRET_SUCCESS`.

**Can an app join with video or audio off?** Yes. The `JoinParam4WithoutLogin` struct has the booleans `isVideoOff` and `isAudioOff` for this. It also stores `meetingNumber` as a `UINT64`, and its `const zchar_t*` fields include the display name `userName`, the meeting password `psw`, the personal link name `vanityID`, `customer_key` and `webinarToken`.

**Where are chat and participant features found?** `IMeetingService` provides them through controllers. `GetMeetingChatController()` returns an `IMeetingChatController*`, and `GetMeetingParticipantsController()` returns an `IMeetingParticipantsController*`. Recording, audio and video follow the same pattern: `GetMeetingRecordingController()` (`IMeetingRecordingController*`), `GetMeetingAudioController()` (`IMeetingAudioController*`) and `GetMeetingVideoController()` (`IMeetingVideoController*`).

**Which `SDKError` codes report missing devices?** `SDKERR_NO_AUDIODEVICE_ISFOUND` means no audio device, and `SDKERR_NO_VIDEODEVICE_ISFOUND` means no video device.

**What other `SDKError` codes are listed?** Besides `SDKERR_SUCCESS`, an uninitialized SDK produces `SDKERR_UNINITIALIZE`, and missing authentication produces `SDKERR_UNAUTHENTICATION`. Calling an API too frequently gives `SDKERR_TOO_FREQUENT_CALL`, while a failed memory allocation gives `SDKERR_MEMORY_FAILED`. The remaining codes are `SDKERR_NO_PERMISSION`, `SDKERR_INVALID_PARAMETER`, `SDKERR_SERVICE_FAILED` and `SDKERR_INTERNAL_ERROR`.